**Checking whether a profile is supplying your Claude Code credential**

To find out whether an Anthropic profile (a named credential configuration file) or federation variables are behind your Claude Code session, look for a row labeled `Profile` where `Login method` would otherwise be. That row identifies the source Claude Code selected. The account behind it shows up under `Organization` and `Email` when the profile is actually the credential being used. All of these rows come from running the `/status` command at the Claude Code prompt.